A newly promoted operations manager at a logistics company opens the Enterprise Admin Console for its Claude Desktop third-party (Desktop 3P) deployment, hoping to see how heavily staff use the app, and finds no figures. Nothing is broken. Usage analytics is off by default, so nothing is counted until someone enables it.

Once enabled, it counts sessions and tokens from two places in Claude Desktop: the Claude tab and the Code tab. Before asking an Owner to flip it on, the manager should check two conditions. An organization that is HIPAA-ready can't turn usage analytics on, and neither can one that has customer-managed encryption keys. If neither applies, an Owner or Primary Owner can enable it under **Organization settings > Desktop 3P > Telemetry & updates**.